**Claude Opus 5.6 through a cloud provider**

Claude Opus 5.6, when used through a cloud provider, should run with 30-day retention unless Anthropic has confirmed that the organization is eligible for zero data retention. To find out, the organization asks its account team whether it can use the model on that provider with zero data retention. Amazon Bedrock customers have a second route, because AWS can also confirm eligibility there.